**Build finished, Claude's last response was omitted, and my last message already has a block for that call. Overwrite or merge?**

That depends on which block it is. For Claude API async tools:

- **First running result** (the initial `tool_result` with `status: "running"`): replace it with the final result alone, and carry over whatever identifies the work, such as the job ID.
- **Progress update** (a later result that your application sent with interim output): replace it with one block that has the output of both and the new result's `status`. A plain overwrite would lose the update's output.

In the first case, the message ends up as:

```json
{
  "role": "user",
  "content": [
    { "type": "tool_result", "tool_use_id": "toolu_07", "content": "Build 58: succeeded, 3 warnings" }
  ]
}
```